A strength-coaching app prints a "why this workout" note under each plan, copied from the guidance that its agent receives from a second Claude model. In a trial with newer models, the plans still arrive, but the note field holds only a stand-in value.

This is expected with some advisor models in Claude Managed Agents (beta). An advisor is the second model that an agent consults, and with certain advisor models the agent reads the full advice while the client sees only a placeholder.

Changing either model can lead here. Swapping the advisor is the direct route. Upgrading the agent's own model can force it, since the two models must form a valid pair and the new model might pair only with an advisor of this kind. Because the app's code reads the advice, the developer should check how advisor consultations work before changing either model on the production agent.